**Does Claude just scale the long side down to 1,568 px?**

*I've been scaling my 1920×1080 screenshots to 1568×882 to mirror what a standard-tier Claude model does. Every coordinate is still off. What am I missing?*

The second limit. Besides capping edge length, Claude caps visual tokens (`⌈width / 28⌉ × ⌈height / 28⌉`, at most 1,568 on the standard resolution tier). For almost every photo or screenshot, that token budget decides the final size. The edge limit governs only elongated images, like panoramas or tall phone screenshots.

On the standard tier, your 1920×1080 screenshot becomes 1456×819. Assuming 1568×882 shifts all coordinates noticeably. Compute the largest aspect-preserving size that satisfies both limits, and don't scale to the edge length by hand.